Financial analysis, projections and scenarios are where Claude concentrates its new writing when it assembles an initiation report. The company background is handled differently: pages 6-17, called the Company 101 sections, reuse the research document from Task 1 nearly word for word, changing only the formatting. The initiating-coverage skill in the equity-research plugin of anthropics/financial-services, Anthropic's repository, checks this under a "Content Reuse" heading in its quality checklist and labels it critical.